After upgrading the web search tool in a procurement assistant to `web_search_20260209`, a developer learns that the default setup no longer qualifies for the no-retention arrangement the company already uses with the Claude API. Rolling back to the older version looks like the only fix, but one field solves it.

Zero Data Retention (ZDR) can be used with `_20260209` and later versions of web search and web fetch once dynamic filtering is switched off. Dynamic filtering is the feature that uses code execution internally to filter search results. Setting `allowed_callers` to `["direct"]` on the tool definition disables it:

```json
{
  "type": "web_search_20260209",
  "name": "web_search",
  "allowed_callers": ["direct"]
}
```

With this setting, only direct calls from Claude can reach the tool, so the internal code execution step is skipped. The assistant stays on the newer tool version and gives up dynamic filtering.